**npm won't let me uninstall the old Claude Code. How do I get the native one to run?**

*`npm uninstall -g @anthropic-ai/claude-code` dies with a permission error on my Mac.*

You don't have to remove the npm copy. On macOS or Linux, make your shell find the native `claude` before the npm one by ordering your PATH, the list of folders the shell searches for commands.

1. If `~/.local/bin/claude` doesn't exist, run `claude install` to create it.
2. Move `~/.local/bin` to the front of PATH with an `export PATH` command for Zsh or Bash. Do this even if the folder is already somewhere in PATH, because its position is what matters.
3. Open a new terminal and run `which -a claude`.

The first entry should be `/Users/you/.local/bin/claude` or `/home/you/.local/bin/claude`.